**I just got handed a case from a colleague who's away, and I have no idea where it stands. Our firm uses Referent. Can Claude catch me up?**

The Referent plugin for Claude has a skill for this called matter-brief, meant for when a user asks what is happening on a matter. It gets you up to speed on a matter held in Referent by covering its status and chronology, the deadlines coming up, recent documents and correspondence, tasks still open, and the matter's financial position. The plugin, listed in the Claude marketplace, reaches your firm's Referent workspace over MCP.